An IT help-desk agent at a furniture maker has every tool from its ticketing, inventory and directory integrations turned on, though it uses about six. After the upgrade to self-hosted Claude Managed Agents 0.20.0, the inference bill rose and a few long conversations ended abruptly.

Those integrations are MCP servers, and each of their tools has an input schema that describes its arguments. In 0.20.0, each model request became able to carry up to 256 KiB more of these schemas. Larger requests can cost more, and the schemas take up room in the context window. A request that overflows the context window ends the session.

The remedy is to enable only the MCP tools that the agent needs. For this help desk, that means keeping the handful it calls and disabling the others.